A custom connector in claude.ai is the tool a member uses to verify a Claude Enterprise MCP tunnel deployed with Docker Compose. Each MCP server behind the tunnel has one such connector, added by an Owner. For the test, a member of the organization opens their own connector settings in claude.ai, locates the connector, and signs in by clicking **Connect**. After signing in, the member asks Claude to run one of the tools that the connector offers. The engineer then looks for that tool call in the log of the stack's proxy, `mcp-proxy`.